A freelancer is about to add live video consultations to an interior decorator's booking site. He needs to tell the client which keys and identifiers to gather, and which piece he must build on the server.

The Meeting SDK Web 5-Minute Preflight Runbook in the Zoom plugin for Claude lists the required credentials for a Zoom Meeting SDK Web integration:

- Meeting SDK app credentials, meaning the Client ID and Client Secret.
- A Meeting SDK signature/JWT, generated by the backend.
- Meeting identifiers: `meetingNumber` and the password.
- A ZAK, the credential used for host start flows, when needed.

The signature is the server-side piece, since the runbook specifies that it is backend-generated. The ZAK is conditional: it comes into play where the decorator starts a meeting as host. Confirming these items is step 2 of the runbook.